**My agent says `claude-opus-5-6`, but what ID does the self-hosted Claude Managed Agents server send to Amazon Bedrock? We want the global profiles.**

By default, the server puts `us.anthropic.` before each model ID, and the result names a cross-region inference profile. To use another family of profiles, set `inference.model_id_prefix`:

```yaml
inference:
  provider: bedrock
  region: us-east-1
  model_id_prefix: global.anthropic.
```

To map one model individually, use `inference.model_id_overrides`, with the Claude API ID on the left and your account's ID on the right:

```yaml
inference:
  provider: bedrock
  region: us-east-1
  model_id_overrides:
    claude-opus-5-6: us.anthropic.claude-opus-5-6
```

Both IDs in an override must name the same model, because the server builds each request for the model that the agent names. The agent definition itself keeps `claude-opus-5-6`.